**Q: My understanding is that with Zoom Rivet I get TypeScript types out of the box and the whole API, unlike the Swagger file. Correct?**

Correct, going by the comparison in the partner-built Zoom plugin's OpenAPI reference (anthropics/knowledge-work-plugins). It contrasts Zoom Rivet, Zoom's official API client library, with Zoom's OpenAPI specs on these points. On coverage, Rivet reaches the full Zoom API while the specs describe about 103 endpoints. On maintenance, Rivet is listed as actively maintained and the specs as deprecated (2018). On type safety, Rivet has TypeScript built in, whereas the OpenAPI specs require code generation, meaning you must run a generator over the spec before you have typed client code.